**Comparison: two kinds of PRM answer and the discovery URLs Claude.ai derives from them**

A Model Context Protocol (MCP) server that implements Protected Resource Metadata (PRM) returns an `authorization_servers` value, and Claude.ai builds its metadata discovery URLs from that PRM-provided address. A draft announcement in Anthropic's anthropics/claude-ai-mcp repository, covering a deprecation effective January 8, 2026, lays out two cases.

**An authorization server with a path.** The draft marks this setup as recommended. Although Claude.ai has removed path-aware discovery for servers lacking PRM, it still works here, since the path comes from the URL that PRM supplied. For `https://auth.example.com/oauth/tenant42` the order is:

1. `https://auth.example.com/.well-known/oauth-authorization-server/oauth/tenant42`
2. `https://auth.example.com/.well-known/openid-configuration/oauth/tenant42`
3. `https://auth.example.com/oauth/tenant42/.well-known/openid-configuration`

**An authorization server at the root.** For `https://auth.example.com/` the list is shorter:

1. `https://auth.example.com/.well-known/oauth-authorization-server`
2. `https://auth.example.com/.well-known/openid-configuration`

Both lists begin with `oauth-authorization-server` and continue with `openid-configuration`. In the path case, the first two URLs place `/oauth/tenant42` after the well-known segment, and a third URL places it in front of `/.well-known/openid-configuration`. The root case has two URLs and no third.

For the current authorization server metadata discovery logic, the draft refers readers to `src/mcp/client/auth/utils.py` in the MCP Python SDK (modelcontextprotocol/python-sdk). Questions about the change, and requests for help migrating a server, go in an issue in the anthropics/claude-ai-mcp repository.